# Exercise: Pass or Fail for a Repaired Harness

**Setup.** A coding assistant on Claude Fable 5.1 used to trim old tool results between Claude API requests. Claude Fable 5.1 has preserved thinking, so each trim invalidated the `thinking` blocks after it. The team repaired the harness and is checking the migration against its eval with the three-arm protocol, an A/B/C experiment. Arm 1 is the original harness's existing score, Arm 2 is the original harness with `drop_block` (stale reasoning is dropped instead of the request failing), and Arm 3 is the repaired harness. The scores are invented for practice, and noise is about one point.

| Case | Arm 1 | Arm 2 | Arm 3 | Arm 3 notes |
|---|---|---|---|---|
| A | 81 | 74 | 81 | no `prefix_binding_mismatch` entries |
| B | 81 | 74 | 76 | no `prefix_binding_mismatch` entries |
| C | 81 | 74 | 81 | some `prefix_binding_mismatch` entries |
| D | 81 | 74 | 82 | `drop_block` switched off |
| E | 81 | 74 | 83 | newly written test inputs |

**Answers.**

- **A passes.** Both criteria hold: the slice is free of prefix mismatches and the score is within noise of Arm 1.
- **B fails.** Beating Arm 2's 74 is beside the point, because the number to match is Arm 1's 81.
- **C fails.** A matching score satisfies only one of the two criteria.
- **D must be rerun.** Arm 3 keeps `drop_block` set, exactly as Arm 2 does.
- **E must be rerun.** All three arms share a single frozen set of inputs.

Case A counts only if the slice actually replays thinking blocks; a slice that replays none shows zero entries and proves nothing.